**Questions and answers: what the Checkatrade plugin for Claude covers**

*What is it, and where is it found?*
Checkatrade is a Claude plugin for finding local UK tradespeople and booking fixed-price jobs without leaving Claude. Its page in the Claude marketplace is claude.com/marketplace/plugins/checkatrade.

*Which trades can it reach?*
The listing names plumbers, electricians, builders, handymen, roofers, plasterers, carpenters and joiners, painters and decorators, tilers, kitchen and bathroom fitters, locksmiths, gardeners and landscapers, and Gas Safe registered heating engineers. It says many more trades are included. In the listing's description, these people make up the UK's trusted network of vetted and reviewed tradespeople.

*Does it handle urgent problems?*
Emergency callouts are among the example jobs in the listing. So are faults such as a burst pipe, a broken boiler, no hot water, a blocked toilet or drain, faulty wiring and a fuse box that keeps tripping.

*What about smaller or slower problems?*
The examples also include a tap that leaks or drips, damp, a leaking roof or missing tiles, general repairs, and odd jobs for a handyman.

*Can it be used for large building work?*
Yes. Bigger projects are on the list too, and the listing mentions renovations, loft conversions and extensions by name.